**Q: We just installed Claude for Manufacturing. I assume it wakes itself up overnight and builds the morning report without us setting anything up?**

A: No, it doesn't. The plugin's scheduling document states that a plugin cannot schedule itself. What Claude for Manufacturing ships is skills, which are markdown files that shape how Claude works. It ships no running process, and in the document's words, "Nothing inside this repository can wake up at 4am." The document also gives a warning about this assumption: pretending otherwise is how a plant ends up believing a report is being produced when nothing is producing it. Something on your side has to start a Claude session before the morning report gets written.